`/clear` and `/branch` in Claude Code don't cut you off from a running MCP task, the kind of long job that a Model Context Protocol server runs itself. The same holds for using `/resume` to switch to another session that isn't running in the background. In all three cases, the result arrives in your current conversation for as long as Claude Code stays open. After you exit, go back to the session in which the task started:

```bash
claude --resume
```